**Q: New admin here. What does a locked-down Claude Code managed settings file look like for machines that use Claude apps gateway and accept settings from host apps?**

It combines gateway sign-in, the `parentSettingsBehavior: "merge"` opt-in for parent settings (settings an app passes when starting Claude Code), all five `allowManaged*Only` locks, and the allowlists those locks govern:

```json
{
  "forceLoginMethod": "gateway",
  "forceLoginGatewayUrl": "https://claude-gateway.internal.example.com",
  "parentSettingsBehavior": "merge",
  "allowManagedPermissionRulesOnly": true,
  "allowManagedMcpServersOnly": true,
  "allowManagedHooksOnly": true,
  "allowedMcpServers": [{ "serverUrl": "https://mcp.internal.example.com/*" }],
  "sandbox": {
    "network": {
      "allowManagedDomainsOnly": true,
      "allowedDomains": ["github.com", "*.npmjs.org"]
    },
    "filesystem": {
      "allowManagedReadPathsOnly": true,
      "denyRead": ["~/"],
      "allowRead": ["~/projects"]
    }
  }
}
```

Three locks sit at the top level, and the two sandbox locks are nested under `sandbox.network` and `sandbox.filesystem`. Replace the gateway URL, MCP server pattern, domains, and paths with your organization's own values.